# Handover message: creating your first agent on our local Managed Agents server

Hi Noor,

The self-hosted Claude Managed Agents Compose stack, which is for development only, is running on the spare machine. Leave my terminal for `docker compose` commands. Open a second one in the same `compose` directory and use it for the `ant` CLI. This reads the server API key out of `.env`:

```bash
export ANTHROPIC_BASE_URL=http://127.0.0.1:8400
export ANTHROPIC_API_KEY=$(grep '^CMA_SERVER__API_KEY=' .env | cut -d= -f2)
```

Next, save this as `quickstart-agent.md`. It defines an agent that has the built-in tools and runs them without asking you first.

```markdown
---
name: Quickstart agent
model: claude-opus-5-6
tools:
  - type: agent_toolset_20260401
---

You are a helpful assistant.
```

Create the agent from the file:

```bash
ant apply --yes quickstart-agent.md
```

You will see a `404` and the words `could not determine the organization and workspace` before the agent is created. Both are normal on a server of our own.

Starting a session takes two IDs, one for the agent and one for the environment. The stack calls its environment `compose-sandbox`, so you can fetch both IDs by name:

```bash
AGENT_ID=$(ant beta:agents list --format raw \
  --transform 'data.#(name=="Quickstart agent").id' --raw-output)
ENVIRONMENT_ID=$(ant beta:environments list --format raw \
  --transform 'data.#(name=="compose-sandbox").id' --raw-output)
```

The text inside `name=="..."` for the agent is the `name` from the file's frontmatter, so change both together if you rename it in your copy.

One more rule for that second terminal: never run `docker compose up` there. Compose would hand those two exported variables to the server, and the server would call itself instead of the Claude API.